Channel concentration is a measure in the growth-pulse skill of Anthropic's small-business plugin that looks at how much revenue comes from one channel. Under the skill's default thresholds, it is green when no single channel is above 60% of revenue, yellow when one channel is at 60% to 80%, and red when one channel is above 80%. The red level is a fragility flag even when the trend is up. These defaults should be tuned to the owner's actual targets.